**Q: I deleted the memory file where my agent had jotted down an access token. That's the cleanup done, isn't it?**

That is only half of it. When a secret has been written to a Claude Managed Agents memory store (public beta, header `agent-memory-2026-07-22`), the remedy has two parts: delete the memory, and redact the affected memory versions.

The second part matters because every mutation to a memory produces an immutable snapshot called a memory version (`memver_...`). Those snapshots form the memory's audit trail, so the versions that captured the token need redacting as well. For future sessions, supply the token through a vault `environment_variable` credential, since credentials, API keys and tokens should never be kept in memory stores.